**Q: I noticed Anthropic took the Sentry × Claude Managed Agents example out of the cookbooks repo. My guess is that's because it's an app and not a notebook. Is that the reason?**

Yes, that is the reason Anthropic gives. The Sentry × Claude Managed Agents example is a runnable app rather than a notebook, and runnable apps belong in anthropics/claude-quickstarts, so it was moved to `managed-agents/sentry` there.

The anthropics/claude-cookbooks repository keeps the notebook demos. One of them is `sre_incident_responder.ipynb`, which puts Claude Managed Agents, Anthropic's hosted runtime for stateful, tool-using agents, on the on-call path: a pager alert starts a session, and the agent investigates and opens a PR. That notebook stayed in claude-cookbooks when the Sentry app left.